"Restrict verified-domain connectors to your enterprise," a Claude Enterprise setting, stops a restricted connection at sign-in. Someone who tries to connect a supported service with a verified-domain address from a Claude account outside the organization sees: "This corporate identity belongs to an Enterprise that manages access through their own Claude account. Sign in to your organization's Claude account to use this connection." The message is shown only to the person making the attempt, and admins receive no notification.